Search, located at the top of the page in Claude's new Organization settings layout for Team and Enterprise plans, finds a setting by its name. It has a keyboard shortcut: Cmd+K, or Ctrl+K on Windows. The shortcut opens Search on most pages but not all of them, and the box at the top of the page can be used directly as well.